Why does a weekly cron job in Claude Managed Agents (beta) still use the old agent version after the agent was updated? A scheduled deployment keeps the version it has, regardless of later changes to the agent. Each deployment run record shows the version involved, for example `"agent": { "type": "agent", "id": "agent_01ghi789", "version": 3 }`. Moving to the latest version takes an update of the deployment that repeats the same agent ID in its `agent` field.